The tres-export-3rd-party-contacts skill in the TRES Finance plugin for Claude Code fills its "Address details" tab from three kinds of input. `Network` is inferred from the format of the address. `Inflow Txs`, `Outflow Txs`, `Inflow USD` and `Outflow USD` are taken from the results of `accountTxsSummary`, the GraphQL query that lists the unidentified addresses. `Total USD` is calculated as the sum of the inflow and outflow fiat values. The query fields involved are:

```graphql
inflowTxCount
outflowTxCount
inflowFiatValue
outflowFiatValue
```